Plugins recorded in your user settings are not loaded by a Claude Code cloud session. For anyone relying on automatic vulnerability checks of Claude's code changes, this means a personal install does nothing in the cloud. The security-guidance plugin installed at user scope covers the local sessions started on the machine where you installed it, and a cloud session starts without that copy of the plugin.